**Comparing the human's call with the agent's recommendation**

When a person decides an escalated case in the Claude Cookbook's fraud review agent (Claude Managed Agents with MongoDB Atlas), the audit trail keeps both opinions: the human's decision and the decision that the agent recommended. They are stored in a `warning`-severity event named `escalated_to_human`. Cases that were not escalated get a simpler event from this Python call:

```python
audit = build_audit_event(
    "decision_stored", transaction_id, decision_id=decision_doc["decision_id"]
)
```

Either event is inserted into the `audit_events` collection, while the decision document itself lands in `transaction_decisions`.